**Q: I need to define a type for the response from the Claude API's external key validation call. Which fields come back, and can any of them be null?**

The response from Validate External Key (`POST /v1/organizations/external_keys/{external_key_id}/validate`) contains three fields:

- `type`: always the string `"external_key_validation"`.
- `status`: `"failure"` or `"success"`, reporting the outcome of Anthropic's encrypt/decrypt roundtrip against the configured KMS key.
- `error`: a string or null. It carries the error message when `status` is `failure`, and it is null otherwise.

`error` is the field to model as nullable. A failed validation has this shape:

```json
{
  "error": "error",
  "status": "failure",
  "type": "external_key_validation"
}
```